Inferences get priced and then contractually committed to, and a tolerance without a source counts as an inference. That risk is why the contract rejects any `specs` entry lacking a source reference and why the downstream `quote-build` skill blocks on such an entry. It is also why deriving a tolerance from the kind of feature, from typical practice or from the print's other dimensions is prohibited for Claude in the customer-inquiry-intake skill of Anthropic's Claude for Manufacturing plugin.